An M&A adviser keeps rewriting the opening paragraph about a client that is up for sale. One version says so little that it could be any business, and another mentions the headquarters city and gives the client away.

Anthropic's Investment Banking plugin, in the anthropics/financial-services GitHub repository, has a teaser skill for anonymous one-page sell-side profiles, and it sets limits for this paragraph. The company description runs 2-3 sentences and covers three things. It says what the company does without naming it. It states the market position, with phrasings such as "a leading provider of..." or "a top-3 player in...". It gives the geography at region level and does not name a city. For the adviser, that means keeping the business activity and the standing in the market, and swapping the city for its region.